A rollout plan, Anthropic argues, rests on an organization knowing two things: what has changed and which changes matter most. By Anthropic's account, release notes cannot tell an organization which changes matter for it, and Claude ships monthly in four places, namely chat, Cowork, Claude Code and the Claude Platform. Anthropic makes this case on its page for the webinar "Claude Rearview Roadmap Review: October 2026".